**datarobot-data-preparation**

`datarobot-data-preparation` is a skill within the DataRobot Agent Skills plugin in the Claude marketplace. It supplies tools and guidance for four things: data upload, dataset management, data validation, and preparing data for DataRobot projects. Its description gives the occasion for it in these words: "Use when uploading datasets, managing data, or validating data for DataRobot."